**Interview preparation: explaining Claude's build paths aloud**

Candidates for roles that involve Claude Platform may be asked to compare the three ways of building with Claude. Each prompt below comes with the content of a strong answer.

**"What separates the three paths?"** Name the trade-off first. The paths differ in the control a developer retains and in the implementation handed to Anthropic. Then place them in order: the Messages API for the most control, the Claude Agent SDK in the middle, and Claude Managed Agents for the most offloading.

**"What exactly does Anthropic host in Claude Managed Agents?"** List all three items: the agent loop, tool execution and the runtime. The agent loop is the cycle that carries an agent through its task. Add that neither other path moves this much of the work to Anthropic.

**"Why is the Claude Agent SDK called the middle option?"** Give both halves. The SDK hands you the agent loop and tool execution, yet the process in which they run is yours to operate. An answer that omits the second half blurs the SDK with Claude Managed Agents.

**"On which paths would you write the loop yourself?"** Only on the Messages API. The SDK provides the loop and Managed Agents hosts it.

**"Who looks after the environment?"** Answer path by path. A Messages API team runs its own infrastructure, a Claude Agent SDK team operates the SDK's process, and a Claude Managed Agents team relies on a runtime that Anthropic hosts.